Two dated header values appear together in the example calls that delete an environment, whether the call goes to the Claude API directly, to Claude Platform on AWS, or to Google Cloud (Anthropic managed). The date `2026-10-21` is the value of `anthropic-version`. The beta value, sent as `anthropic-beta: managed-agents-2026-04-01`, is the Managed Agents beta header used with the beta Delete Environment endpoint.